**We ran a month of sessions before anyone attached memory to the agent. Is all that history useless for Dreams?**

*I'd hate to think we're locked out because we never had a store in the first place.*

That history is usable. A dream in Claude Managed Agents, the research-preview job that curates agent memory, always takes a pre-existing memory store as an input alongside the sessions, and having only transcripts doesn't lift that requirement. The fix is one extra step: create an empty memory store first, then pass its ID as `memory_store_id` in the `memory_store` input. List your old sessions, from 1 to 100 per dream, in the `sessions` input. Claude mines those transcripts for patterns and insights and writes them to a separate output memory store.